A user profile mismatch can block External Storage, the Claude API's beta resource for a bucket in an organization's own cloud account. The conflict arises when the storage's user profile differs from that of storage attached to the Workspace, or of storage the Workspace once had for safeguards data that is active or draining. The fix depends on what the conflicting storage is used for. If it serves only transcripts, detach it. If it is safeguards storage, detaching won't help and a new Workspace is needed. The API signals this with HTTP 400 and the error code `storage_profile_still_required`:

```
error_code: "storage_profile_still_required"
```